The Elixir LS plugin brings the ElixirLS language server to Claude Code, and its Claude marketplace listing suggests three example prompts to try once it is installed. The first is "Find all compiler warnings in this Phoenix project," the second is "Refactor this GenServer module," and the third is "Explain what this Ecto changeset pipeline does."